AI Fluency for Scientists (beta), a Claude Academy course, is aimed at working scientists in the life sciences, whether their work is at the bench, computational or clinical. It assumes no prior AI experience. Individual lessons run from 2 to 7 minutes, and most of them are hands-on exercises that the learner carries out in Claude.